**Why is there a stray backslash in the middle of a tag in my Claude Code subagent's report? The file it quoted doesn't have one.**

Claude Code put it there. Before Claude reads a subagent's final report, Claude Code scans the report for text that imitates Claude Code's own output. Examples include a `<system-reminder>` tag and a line that begins with `Human:` or `Assistant:`. Wherever the scan finds such an imitation, it inserts a backslash. The purpose is to make the imitation read as ordinary text, so that it isn't mistaken for a real part of the conversation. The scan doesn't remove or reword the quoted text.